Zapier has, for over a decade, let non-technical users create automation workflows for repetitive tasks. Reid Robinson, Zapier's Lead Product Manager of AI, put it this way in Anthropic's Claude Enterprise case study: "Zapier, at its core, is about enabling non-technical people to build things they didn't think possible." The case study says this foundation of democratizing technology positioned Zapier to embrace generative AI both internally and for its customers.